**Recovering when the proxy check fails after a Docker Compose tunnel change**

A Docker Compose host shouldn't receive requests while the proxy of its Claude Enterprise MCP tunnel has an error after a change. Stopping the tunnel client takes the host out of service. Fix the error next, and rerun this whole command rather than a part of it:

```bash
docker compose stop tunnel-client &&
  docker compose up -d --force-recreate mcp-proxy tunnel-client &&
  sleep 5 && docker compose logs mcp-proxy
```

The trigger for this recovery, which opens with `docker compose stop tunnel-client`, is a proxy log that doesn't show `mcp-proxy listening`.